**What a successful skill lookup contains**

When retrieving a skill from the Claude API succeeds, the status is 200 and the body is JSON. The example body includes the skill's identifier (`id`), its display name (`display_name`), the ID of its latest version (`latest_version_id`), two timestamps (`created_at` and `updated_at`), a `source` object and a `type` field. This structure is the Skill object, the return value of the Get Skill endpoint, `GET /v1/skills/{skill_id}`.